The team behind a travel itinerary planner wants status lines while Claude reasons about routes. A developer adds `"display": "titles"` to the `thinking` object of the Messages API request, and the call comes back with a 400 error.

A missing beta header produces exactly this result. Thinking titles, the short lines that report what Claude is working on, are in beta, and the Claude API rejects the `"titles"` display value with a 400 error when the header is absent. Three things have to be in place:

1. The request is streamed.
2. `thinking.display` is `"titles"`.
3. The header `thinking-display-titles-2026-12-01` goes with every request.

In the Python SDK, these are the relevant arguments to `client.beta.messages.stream`:

```python
betas=["thinking-display-titles-2026-12-01"],
thinking={"type": "adaptive", "display": "titles"},
```